RAINN (the Rape, Abuse & Incest National Network) built its own redaction pipeline, with Claude Code's help, to remove survivors' personal details in real time and keep messages from being logged or stored. CTO William Bondurant gave the example of a survivor typing "I live at 123 Maple Lane," which has to be redacted and wiped. He said the redaction runs entirely in RAINN's own system, and the survivor's message is never sent to or stored by Claude.